**Q: A coworker has a feature in the Claude iPhone app that I don't see anywhere. Is something wrong with my app?**

Your copy of the app may simply be behind. When the latest features aren't appearing in Claude for iOS, the fix may be a manual update through the App Store. Open the App Store, tap the "My Account" button or your photo at the top of the screen, scroll down to the pending updates, and tap "Update" next to Claude for iOS.

One exception applies on Enterprise plans. If you use Claude for Intune, the managed version of Claude for iOS, and your organization installed it through Intune, your IT team controls when the app updates.